**Briefing: long demonstrations and token cost in Claude computer use**

*Subject.* Anthropic's article "Best practices for computer and browser use with Claude", published May 13, 2026, covers a record-and-replay pattern that Claude in Chrome calls "Teach Mode". Its recommendations apply to the Claude 4.6 family (Opus 4.6, Sonnet 4.6, Haiku 4.5) and Opus 4.7.

*What a recording holds.* The recommended minimum is click events, keyboard input, navigation changes and a screenshot at each action.

*What playback sends.* In Anthropic's made-up expense report illustration, the playback service builds a prompt from the demonstration context, all of the annotated screenshots and the specific values in the new request. Claude then adapts amounts and descriptions to the current task, so one recording serves requests with different values.

*The problem.* Anthropic warns that some workflows are too long. They consume a significant amount of input tokens, which degrades latency and increases cost. Workflows also differ in how closely they must track the recording.

*Suggested responses.* The first is a strictness parameter in the context prompt, with three modes named Strict, Adaptive and Goal-oriented. In Goal-oriented mode the end result is the focus and the recorded steps count as hints rather than instructions, which suits an interface that changes frequently around a stable goal. Anthropic pairs this mode with summarization: a model condenses the recorded demonstration, and the computer use model receives the summary. The second response applies when input token count makes full replay impractical, and it is to consider compacting the workflow first and then using it as an example.